The /close-month workflow in the Claude for Small Business plugin includes a step where Claude flags items that need a second look: uncategorized transactions, likely duplicates and expenses without a receipt. Sorting those flags is the user's job. The user tells Claude what each item is, for instance "the Coastline charge is packaging, cost of goods", and Claude updates the reconciliation spreadsheet to reflect the answer.